Anthropic's beta transparency log, the signed, append-only record of Access Transparency events that eligible customers read through the Compliance API, is supplied for the customer's information. It was not designed to satisfy any security, privacy or regulatory requirement, and it holds no certification for one. Responsibility for determining whether the log fits an organization's own obligations lies with the customer.